**`OpenTelemetryContentMode.Content` (Anthropic C# SDK)**

`OpenTelemetryContentMode.Content` is the content mode value that makes the Anthropic C# SDK record content in its OpenTelemetry traces. It is assigned to `ContentMode`, which is nested under `Traces`, which in turn sits under the `OpenTelemetry` property of `AnthropicClient`. The `OpenTelemetryContentMode` type comes from the `Anthropic.Core` namespace.

```csharp
using Anthropic;
using Anthropic.Core;

AnthropicClient client = new()
{
    OpenTelemetry = new() { Traces = new() { ContentMode = OpenTelemetryContentMode.Content } },
};
```